**Surely when a fallback model rescues a refused request, the refused part is free and everything bills at my requested model's price?**

Neither assumption holds for a decline that happens mid-stream. With the Claude API's beta server-side refusal fallbacks (the `fallbacks` parameter, which re-runs a policy-declined request on another model in the same call), the two parts are billed separately. The mid-stream decline is billed at normal rates. The rescue is billed at the fallback model's own rates, and cache repricing is applied automatically.

Say you request `claude-fable-5-2` with `fallbacks=[{"model": "claude-opus-4-8"}]` and it declines partway through its output. You pay normal rates for that attempt, plus `claude-opus-4-8` rates for the rescue. A decline before any output is a separate billing case, described on Anthropic's "How refusals are billed" page.